# Self-test: four scenarios on Google Cloud KMS keys in Claude

Each scenario involves a customer-managed encryption key (CMEK), a key that you keep in Google Cloud KMS and let Claude use to protect your data. Decide on an answer before you read the one given.

**1. An engineer labels a key with the Anthropic organization ID in capital letters. Will the key pass?**

No. The key needs the label `anthropic-org-<ORGANIZATION_UUID>` with the value `true`, and the ID, a UUID without the `org_` prefix, must be lowercase. Verification fails without exactly that label.

**2. Put these Claude Console tasks on Claude Platform in order: attach, add, verify.**

Add comes first, with a display name, the provider if the dialog box asks for one, and the key's full resource name. Verify comes second. Attaching the key to a workspace comes last and can't be undone. A team that prefers scripting on Claude Platform can use the Admin API for this part.

**3. A team on Claude Models on Google Cloud (Anthropic managed) looks for its own add-and-attach procedure. Which steps apply?**

The Claude Platform steps apply, because no separate procedure exists. The administrator opens the Claude Console from Google Cloud and needs the `roles/claude.admin` IAM role instead of Organization Admin.

**4. A Claude Enterprise Owner plans a second key for another department. Is that possible?**

It isn't. On Claude Enterprise, CMEK covers the entire organization, only one key can be added, and adding it is permanent. Workspace-level attachment is a Claude Platform feature, where a key is first listed under **Encryption keys** and attached to a workspace in a later step.